Labeling a missing amount as "unlimited" is accurate only for a Claude Enterprise member's effective spend limit row, where `null` means unlimited and `"0"` means no use beyond the plan's included usage. A configured row in the Spend Limits API is less informative: its null indicates just that no numeric limit is set. Python code that fetches a configured row with the beta method `client.beta.organization.spend_limits.retrieve(...)` should therefore expect a null `amount` and use a neutral fallback such as `spend_limit.amount or "none"`.